**Minimal inline policy for the Bedrock permission set**

The inline policy on the IAM Identity Center permission set allows Amazon Bedrock inference for users of Claude Desktop on 3P. It is needed with in-app AWS sign-in and named profiles, and not with a bearer token or identity provider sign-in. In its minimal form it allows two actions on the resource `*`:

```json
{
  "Version": "2012-10-17",
  "Statement": [{
    "Effect": "Allow",
    "Action": [
      "bedrock:InvokeModel",
      "bedrock:InvokeModelWithResponseStream"
    ],
    "Resource": "*"
  }]
}
```